Two colleagues from a university lab were planning their day at Code w/ Claude 2026 Tokyo. One spoke English and almost no Japanese; the other was fluent in Japanese and hesitant in English. They wondered whether they would have to split up to understand anything.

They could sit together, because live simultaneous interpretation, meaning translation delivered while the speaker talks, was available in both directions throughout the event. Sessions ran primarily in English, with some in Japanese, and the agenda marked the Japanese ones. The English speaker could therefore follow a Japanese-language talk such as "The last mile is the spec," and her colleague could follow the English talks. One more detail affected their plan: office hours at Code w/ Claude 2026 Tokyo were held in English.